Asking "What is the contents of the report.pdf document?" exercises the whole chain in the Python project of the Claude Academy course "Introduction to Model Context Protocol": the MCP client, the Model Context Protocol (MCP) server and Claude. The expected path has Claude selecting the `read_doc_contents` tool to answer. This end-to-end test is possible after the client's functions have been implemented, and the question is asked in the main application, launched with:

```
uv run main.py
```